**Average prompt length looks inflated for users with skills. Is the Compliance API mixing things in?**

*I compute it from local Claude Code transcripts.*

It can be. In a Compliance API transcript of a local session (one that runs on a user's machine), skill content appears when the client sends it as message content. Once there, it isn't distinguished from other user text, so a length calculation counts the skill's text together with whatever the person typed. Transcripts of remote sessions, which run in the cloud, include skill content as well. For your local metric, treat the number as text the client sent as user content, not as keystrokes.